**Q: I've built agents for a while and I'm curious whether tool syntax errors show up in the numbers. Does the Claude Cookbook tool evaluation example have a clean run and a messy run to compare?**

It does. The sample report of the "Tool evaluation" recipe (September 2025; its Python agent loop sets the model to `claude-sonnet-4-6`) includes two tasks that were both marked correct but differed in effort. In the photon energy task, the example calculator tool accepted the agent's first expression, and the task finished with 1 call in 8.61 seconds. In the quadratic equation task, the agent got errors from `sqrt` and then from `^` before switching to `**`, and the task needed 4 calls and 16.37 seconds. The figures appear in each entry's Tool Calls and Duration fields.